**Cognee Memory (plugin for Claude Code)**

Cognee Memory is a plugin listed in the Claude marketplace that gives Claude Code a memory built on a Cognee knowledge graph, the store in which Cognee keeps permanent data. Its listing names three capabilities: session-aware storage, auto-routing recall, and persistent learning across sessions. Two modes of operation are supported, local mode and Cognee Cloud.